The `ai-governance-legal` plugin in Anthropic's claude-for-legal repository has three safeguards, as its README describes them. First, citations are tagged by source, so the lawyer knows which ones came from a research tool and which ones need checking. Second, privilege markers are applied conservatively so that nothing waives by accident. Third, consequential actions, namely filing, sending and executing, are gated behind explicit confirmation.